Sofia logs how long her tutoring app's Claude calls take from start to finish, but students care about how soon words begin to appear. She wants that number along with token usage.

That number is time to first token. The Claude Cookbook's speculative prompt caching recipe measures it by streaming with the Anthropic Python SDK's `AsyncAnthropic` client:

```python
start_time = time.time()
first_token_time = None
async with client.messages.stream(
    messages=[message],
    model="claude-sonnet-5-5",
    max_tokens=4096,
) as stream:
    async for text in stream.text_stream:
        if first_token_time is None and text.strip():
            first_token_time = time.time() - start_time
            break
    response = await stream.get_final_message()
```

The loop stops at the first non-empty text and records the elapsed time. `await stream.get_final_message()` then returns the full response, whose `usage` holds token statistics such as `input_tokens`, `output_tokens` and `cache_read_input_tokens`.